"Is the cinema lens free before Friday's shoot?" A film equipment rental house's Python script sends that question to the Claude API with a lookup tool attached. It prints a short remark and an item ID, then exits. Suspecting a cut-off reply, the developer raises `max_tokens`, and nothing changes.

The reply was complete: it ended at Claude's first tool call, and a single request goes no further. The answer needs a tool loop, which runs each call, returns the result and asks again. Anthropic's inventory agent tutorial on `claude-opus-5-6` uses this shape, where `send()` wraps `client.messages.create` and `RECORDS` is a dictionary of records:

```python
while True:
    response = send()
    messages.append({"role": "assistant", "content": response.content})
    if response.stop_reason != "tool_use":
        break
    results = [
        {
            "type": "tool_result",
            "tool_use_id": block.id,
            "content": RECORDS.get(str(block.input["id"]), "Not found"),
        }
        for block in response.content
        if block.type == "tool_use"
    ]
    messages.append({"role": "user", "content": results})
```

Any `stop_reason` other than `"tool_use"` ends the loop.